A sports scores widget limits Claude's browsing with a substring test on the address, which also passes look-alike hosts. The developer wants a better starting point.

Anthropic's example check for the browser toolset URL policy (beta, Python and TypeScript SDKs) parses the URL:

```python
import re
from urllib.parse import urlsplit

ALLOWED_HOSTS = ("example.com", "iana.org")
SCHEME_PREFIX = re.compile(r"[a-z][a-z0-9+.-]*:", re.IGNORECASE)

def is_allowed(url: str) -> bool:
    if url.lower() == "about:blank":
        return True
    with_scheme = url if SCHEME_PREFIX.match(url) else f"https://{url}"
    try:
        parts = urlsplit(with_scheme.replace("\\", "/"))
    except ValueError:
        return False
    host = parts.hostname or ""
    listed = any(host == name or host.endswith(f".{name}") for name in ALLOWED_HOSTS)
    return parts.scheme in ("http", "https") and listed
```

It permits `about:blank` and prepends `https://` when no scheme is present. Backslashes become slashes because browsers read them that way in web URLs. Only `http` or `https` URLs on a listed host or its subdomain pass. The TypeScript `isAllowed` uses `URL.parse`. Swap in your own hosts, and treat it as an example short of production grade.